The resource name `sms_campaign_number` appears in the Zoom Phone OAuth scopes that attach phone numbers to SMS campaigns and detach them. In the Zoom plugin's granular scopes reference, a table of Zoom API endpoints and their scopes in anthropics/knowledge-work-plugins, the write form covers "Assign a phone number to SMS campaign" and the delete form covers "Unassign a phone number" in the SMS Campaign group.

```
phone:write:sms_campaign_number:admin
phone:write:sms_campaign_number:master
phone:delete:sms_campaign_number:admin
phone:delete:sms_campaign_number:master
```